**What comes back after setting a member's spend override?**

In the Spend Limits API for Claude Enterprise, a successful `POST /v1/organizations/spend_limits` returns the spend limit object it wrote:

```json
{
  "type": "spend_limit",
  "id": "spl_01RsTuVwXyZaBcDeFgHiJk",
  "created_at": "2026-05-11T10:02:44Z",
  "updated_at": "2026-05-11T10:02:44Z",
  "scope": { "type": "user", "user_id": "user_01AbCdEfGh" },
  "amount": "75000",
  "currency": "USD",
  "period": "monthly"
}
```

The `type` is `"spend_limit"` and the `id` starts with `spl_`; that ID is what you pass to retrieve or delete the override later. `created_at` and `updated_at` are timestamps, `scope` names the member, and `amount` is a string in minor units of `currency`, so this example is $750.00 USD. `period` reads `"monthly"`. The POST requires an Enterprise Admin API key with `write:spend_limits`.